Uploads that keep failing should be spread out and eventually abandoned in favor of a support request. For Claude Platform's Plugins API, leave a backoff wait between one upload and the next, and decide on your own cap for the attempts, bearing in mind that a repeated upload can store the same files twice. At the cap, send nothing further. The identifier to include when you contact support is `request_id`.